**Checking my reading of the Zoom plugin's Windows transcription code: the spoken and translation languages are set with a language object, not a string code. Correct?**

Correct. In this Video SDK example from the partner-built Zoom plugin in Anthropic's knowledge-work-plugins repository, both settings take an `ILiveTranscriptionLanguage*`. It passes that pointer to the live transcription helper's `setSpokenLanguage(language)` or `setTranslationLanguage(language)`, after returning false if either the helper or the language is null. A language's name is read with `getLTTLanguageName()`, which the example uses for logging:

```cpp
ZoomVideoSDKErrors err = m_helper->setTranslationLanguage(language);
if (err == ZoomVideoSDKErrors_Success) {
    std::wcout << L"Translation language set to: " 
               << language->getLTTLanguageName() << std::endl;
    return true;
}
```